The `description` field in the YAML frontmatter of an Agent Skill's `SKILL.md` is required and must be non-empty. Its maximum length is 1,024 characters, and it cannot contain XML tags. In content, it should cover two things: what the Skill does and when to use it.

```yaml
description: Processes Excel files and generates reports. Use when a request involves spreadsheet analysis.
```

In this example the first sentence states the capability and the second tells Claude when the Skill applies.